**Sports scores in Claude**

Sports scores is the capability in the Claude apps that provides current sports data on request for supported leagues and sports. Depending on the question, Claude can give recent results and live scores, upcoming games, league standings and rankings, and detailed game stats, including box scores and player stats. Two limits apply. Detailed game stats are not available for golf or NASCAR, and sports data is currently displayed as text on all platforms rather than as a visual widget.